**Q: New semester, new classes. Which law-student skill handles that, and what can it touch?**

Use the `customize` skill in the law-student plugin from Anthropic's claude-for-legal repository. Its description lists "new semester" among the phrases it is meant for, alongside "change my [thing]", "add a class", "update my profile" and "customize". The skill can adjust six kinds of things in a student's study profile: current classes, learning style, outline preferences, bar prep subjects, seed materials (study documents such as prior outlines and old exams) and study session cadence. You invoke it as `/law-student:customize`, and it changes the profile without repeating the full cold-start interview used for first-time setup.